Every morning a cron job on Olu's laptop fetches a new OAuth token for the sales team's CRM connector, because the old one lapses overnight. When the laptop is off, the agent loses access.

The Claude API can do the renewal. In the beta vaults endpoints, an `mcp_oauth` credential (an OAuth token for an MCP server) created with `POST /v1/vaults/{vault_id}/credentials` takes an optional `refresh` object, which the API uses to get a new access token when the current one expires. Four fields are required: `client_id` (up to 1024 characters), `refresh_token` (up to 8192), `token_endpoint` (the URL used to refresh, up to 2047) and `token_endpoint_auth`.

```json
{
  "auth": {
    "type": "mcp_oauth",
    "access_token": "ACCESS_TOKEN",
    "mcp_server_url": "https://crm.example.com/mcp",
    "refresh": {
      "client_id": "CLIENT_ID",
      "refresh_token": "REFRESH_TOKEN",
      "token_endpoint": "https://crm.example.com/oauth/token",
      "token_endpoint_auth": {"type": "none"}
    }
  }
}
```

Olu should check `client_id` carefully, since it can't be changed after the credential is created.